**Timeline: the life of a bootstrap config in the Claude for Office add-in**

**Startup.** The Claude for Office add-in sends a GET request to the bootstrap endpoint, an HTTPS handler that the organization hosts, and receives JSON that overrides the manifest for the current user.

**Config applied.** The response may carry rules as well as settings. One documented `access_policies` statement has the effect `deny`, the action `addin.access` and a resource of type `open_file`, matched by MIP label GUID. The `<guid>` text is a placeholder to be replaced:

```json
{ "effect": "deny", "action": "addin.access",
  "resource": { "type": "open_file",
    "identifiers": [{ "type": "mip_label_guid", "equals": "<guid>" }] } }
```

**Approaching expiry.** What happens next depends on `bootstrap_expires_at`, an epoch timestamp for the moment the config goes stale. The handler can send it in seconds or milliseconds, because the unit is detected automatically. When the key is present, the add-in fetches the config again before that time arrives.

**Taskpane reload.** When the key is omitted, the config stays in effect until the taskpane, the panel in which the add-in runs inside Office, reloads.

The `/claude-for-msft-365-install:bootstrap` command gives a rule for choosing between the two paths. A handler that vends short-lived tokens should set `bootstrap_expires_at`. A handler should not set it as a keepalive, since a refetch is wasted when nothing in the response expires. A response consisting only of a policy statement like the one above contains no short-lived token, so it can leave the timestamp out.